**Worked example: one early customer moves to `billing:attribution`**

Harbor Notes, a fictional note-taking product, offers Linked billing, the beta Claude Platform feature that lets a customer pay for Claude API usage in the product through their own Claude organization. Its OAuth app is older than the `billing:attribution` scope and carries the deprecated `org:billing_attribution`. A customer named Alder linked with that scope only.

**Starting state.** An engineer, Priya, finds that Alder's code exchange returned an `access_token`. She does not bill with it, because under the deprecated scope that value isn't a customer's own access token. To get Alder real tokens, she prepares the app.

**Preparing the app.** Priya holds the Admin role. On the **Permissions** tab in the Claude Console, she switches on `billing:attribution` under **Billing**, then switches on **Offline access**. She checks that the app has a default workspace, and it does.

**First attempt.** Later that day, she appends the new scopes to the old one:

```text
org:billing_attribution billing:attribution offline_access
```

The pushed authorization request is refused with `invalid_scope`. The deprecated scope is accepted only on its own, and adding either of the other two triggers the error.

**Second attempt.** She drops the old scope from the request:

```text
billing:attribution offline_access
```

**The approval.** A teammate proposes unlinking Alder and creating a new user profile. Priya declines both ideas. This move calls for approving again: Alder goes through the same approval as at the first link, under the existing user profile, while still linked.

**Result.** Alder approves and now has tokens of its own, including a refresh token. Priya replaces the stored connection ID with the new one that the code exchange returns.